An order number that arrives as either digits or text calls for a union, and in Claude structured outputs the choice of keyword decides whether the request succeeds. `oneOf` returns a 400 error, and so does `not`, for JSON outputs and for tools with `strict: true`. `allOf` is supported with some exceptions. The keyword that takes the place of `oneOf`, itself subject to exceptions, is `anyOf`:

```json
{ "anyOf": [{ "type": "string" }, { "type": "integer" }] }
```

Expect some different rules and limits on Claude 5.5 and earlier models.